**Comparison: three evidence-related steps in `/fact-check`**

The `/fact-check` command of the research agent in Anthropic's claude-agent-sdk-demos repository gives Claude a five-step verification process. In order, the steps are claim decomposition, source search, verification assessment, context analysis and source quality evaluation. The second, fourth and fifth examine different things.

| | Source search (step 2) | Context analysis (step 4) | Source quality evaluation (step 5) |
|---|---|---|---|
| Object | Each factual component of the claim | The claim | The sources |
| Activity | Finding evidence | Asking three questions | Rating on four criteria |
| Items | Primary sources, secondary sources, counter-evidence | Missing context, outdated information, omitted caveats | Authority, recency, objectivity, corroboration |

Source search gathers material. For every factual component, Claude is told to find primary sources such as official data and academic papers, to find secondary sources in the form of reputable journalism, and to seek counter-evidence as well.

Context analysis turns back to the claim. Its questions are whether important context is absent, whether outdated information is being passed off as current, and whether caveats have been left out.

Source quality evaluation weighs the sources. Authority means a source's expertise, recency means how current it is, objectivity covers its potential bias, and corroboration means that multiple sources agree.

Time matters in two of these steps, with a different target in each. Step 4 asks whether the claim presents old information as current, whereas the recency criterion in step 5 measures how current a source is.